**Which events should I look for when debugging an MCP tool served by my worker?**

*I wrapped an internal MCP server as custom tools and expected some special MCP event type.*

Look for the ordinary custom tool events. In Claude Managed Agents (beta), the model calls an MCP tool that you wrapped as a custom tool exactly as it calls any other custom tool, which is a tool your own code runs. The exchange has three steps:

1. The agent emits an `agent.custom_tool_use` event.
2. The worker in your self-hosted sandbox forwards the call over its open MCP session to the server on your network, provided the call is allowed.
3. The worker posts the server's response as the matching `user.custom_tool_result`.